Port 8080 shows up twice in the quickstart for MCP tunnels on Claude Platform (research preview), once for each container of the tunnel stack. The proxy config has `listen_addr: ":8080"`. The other occurrence is in the command `tunnel --no-autoupdate run --url http://localhost:8080`, whose URL uses the matching port. That command belongs to the `cloudflared` service, which the Compose file also configures with `network_mode: "service:mcp-proxy"`.